**Decision guide: where should a setting live in the Anthropic C# SDK?**

`AnthropicClient`, the class that C# code uses to reach the Claude API, accepts configuration in several places. The choice depends on who supplies the value and how long it should last.

**The deployment supplies the value.** Use environment variables and construct the client with no arguments: `AnthropicClient client = new();`.

| Environment variable | Property it sets | If unset |
| --- | --- | --- |
| `ANTHROPIC_API_KEY` | `ApiKey` | No default |
| `ANTHROPIC_AUTH_TOKEN` | `AuthToken` | No default |
| `ANTHROPIC_BASE_URL` | `BaseUrl` | `"https://api.anthropic.com"` |

**The code supplies the value.** Assign properties in an object initializer, as in `AnthropicClient client = new() { ApiKey = "my-anthropic-api-key" };`.

**Each supplies a part.** The two styles can be mixed, with some values coming from the environment and others from properties.

**The change is temporary.** Call `WithOptions`, which exists on every client and every service. It gives you altered settings while continuing to use the existing connection pool and thread pool, and the object you called it on stays as it was. The argument is a lambda from the current options to new ones, and a C# `with` expression, which copies a value while replacing the named members, can build the result:

```csharp
var message = await client
    .WithOptions(options =>
        options with
        {
            BaseUrl = "https://example.com",
            Timeout = TimeSpan.FromSeconds(42),
        }
    )
    .Messages.Create(parameters);
```

Here `parameters` is a `MessageCreateParams` request. This call goes to `https://example.com` with a 42-second timeout, and later calls made directly on `client` use its original settings.